**Q: The Browser pane notice says scripts don't run in our SSH previews. So the Files pane is covered too, right?**

Not necessarily, because Claude Desktop's file pane has its own version requirement for the `disableRemotePreviewScripts` managed setting. After restarting Desktop, select **Files** in an SSH or WSL session in the Code tab and open an HTML file from the file tree. Wait a few seconds. When scripts are off, the pane doesn't offer **Preview** (the eye icon) for that file.

A rendered page, or a **Preview** option that stays available, means scripts still run in the file pane. Confirm that Desktop is v7.37095.0 or later, that the key is in a location Desktop reads, and that its value is the JSON Boolean `true`.